# Runbook: updating Claude Tag Bundle repositories after a GitHub reorganization

Use this procedure when repositories or GitHub organizations were renamed, moved, or deleted since you last saved a Bundle's repository lists. A Bundle is the Claude Tag object that grants Claude write or read-only access to repositories. The Claude Tag API is a beta for Claude Enterprise organizations.

**Step 1. Read first.** Get Bundle Repositories returns the names that GitHub has now. Mark each saved name that the read lacks.

**Step 2. Check whether each marked name was reused.** An error won't always protect you. If something else took the name and you're allowed to add it, Update Bundle Repositories accepts it when:

* the original repository was deleted or transferred;
* the list holding the repository changed after the rename, so the Bundle stores the new name;
* your request also carries the renamed repository's current name;
* the repository was renamed twice without its stored name updating in between, and yours is the middle name;
* the entry is `owner/*` and a different connected GitHub organization took that name.

**Step 3. Decide on each reused name.** An accepted name grants access to its new holder. The same request removes the renamed repository or organization if you omitted it. Substitute the current name unless you want that swap.

**Step 4. Count before adding.** A list that gains an entry may hold 1,000 distinct entries, with `owner/*` counted once. More returns `400` with `repository_limit_exceeded`. An update that adds nothing isn't checked against this limit.

**Step 5. Handle oversized lists.** A list filled in claude.ai can exceed 1,000, and you can still read it, resend it, or trim it. To add one entry to a list of 1,150, remove 151 entries in that same request.